Rahul Madduluri, Co-founder and CTO of the phishing defense company Doppel, argues that a defense depending on someone investigating each miss and patching detection weeks later can't keep up with current attackers. "Our systems need to evolve at the rate attackers do," he says. Anthropic's case study on Doppel gives the background: with AI, attackers can now create phishing pages, lookalike domains and voice clones in minutes and run them across email, SMS, phone and social media at once.